**Decision guide: what Airtree's experience says about connecting systems to Claude Cowork**

Claude Cowork gives Claude access to local files and lets it complete tasks autonomously, and it can be connected to other tools. Airtree, a venture capital firm, reported its experience through Partner Jackie Vullinghs in an interview with Anthropic. The points below are one firm's findings.

**How many systems should be connected?** Airtree went broad and linked Cowork to most of the tools its team relies on day to day. Vullinghs stated the firm's conclusion this way: "Claude Cowork's value scales with the number of systems you connect it to."

**Which tools did Airtree choose?** The list is Notion, Slack, Google Drive, Affinity, Gmail, Granola, Harmonic, Canva and Webflow.

**Where did the largest gain come from?** Vullinghs said the biggest wins came from making previously siloed information easy to surface across those systems. This matches the problem Airtree started with, which Vullinghs described not as lack of access to information but as information scattered across many tools.

**What about a system that someone built personally?** Vullinghs built a personal CRM with Claude Code. A custom MCP connects that CRM to Cowork, and because of the connection, other people on the Airtree team can query it.

**Which case applies?** A team whose information sits in everyday tools resembles Airtree's first case, connecting what people already use. A team in which one person has built a data store that colleagues want to query resembles the second, which Vullinghs handled with a custom MCP.